Support staff at a printer manufacturer leave troubleshooting chats idle while customers hunt for cables. The developer, working in TypeScript, asks which failures need hand-written recovery now that Claude's server holds each conversation.

A Messages API message thread (beta, header `message-threads-2026-08-12`) is best-effort and expires 5 minutes after its last request. The SDK thread helper, created with `client.beta.messages.thread({...})` in `@anthropic-ai/sdk` 1.2.0 or later, keeps the full conversation in memory and resends it when a request fails with one of three errors:

- `thread_not_found`
- `thread_already_continued`
- `thread_continue_in_flight`

The replay happens once, so it is not an open-ended retry loop. An idle chat whose thread has expired falls under `thread_not_found`, and the helper recovers from its in-memory copy. By default, `thread_fingerprint_mismatch` and `thread_unsupported_request` still reach the application's code.